Nadia has reproduced a defect that a customer reported and passed it to engineering. She now needs a first reply. The `/draft-response` skill in Anthropic's customer-support plugin includes a fill-in template for acknowledging a bug report:

```
Hi [Name],

Thank you for reporting this — I can see how [specific impact] would be
frustrating for your team.

I've confirmed the issue and escalated it to our engineering team as a
[priority level]. Here's what we know so far:
- [What's happening]
- [What's causing it, if known]
- [Workaround, if available]

I'll update you by [specific date/time] with a resolution timeline.
In the meantime, [workaround details if applicable].

Let me know if you have any questions or if this is impacting you in
other ways I should know about.

Best,
[Your name]
```

It thanks the customer, names the impact and confirms the escalation at a stated priority level. It then lists what is known and commits to an update with a resolution timeline by a specific date or time.